A quality manager's 8D goes to a customer against a contractual format, so applying the Claude for Manufacturing plugin's house styling to it "would be wrong, not nicer." The same holds for NCRs, quotes, supplier RFQ packages and trade study memos, whose shapes are specific to the plant or the customer and are captured when the `onboarding` skill runs. The plugin's artifact style guide, `shared/artifact-style.md`, groups these as controlled documents and forbids restyling them.